**Q: Our plugin marketplace is served from the same origin as our bootstrap server. Do we need a separate credential just for the marketplace in a 3P Claude Desktop deployment?**

No. Claude Desktop v1.37937.0 (2026-08-25) changed `allowedPluginMarketplaces`, which was in beta at the time, on third-party (3P) deployments to handle this case. A `url` marketplace hosted on the bootstrap server's own origin can set:

```
credentialKind: "inferenceCredential"
```

The app then fetches that marketplace with the same sign-in it already uses for its bootstrap configuration, the configuration delivered by your bootstrap server. Both conditions matter: the entry has to be a `url` marketplace, and it has to share the bootstrap server's origin.